**If the Claude Console already has Usage and Cost pages, what does calling an API add?**

The data itself is similar. The legacy Usage and Cost API returns your organization's historical API usage and cost, much like what you see on the Usage page (`platform.claude.com/spending/api-usage`) and the Cost page (`platform.claude.com/spending/cost`).

What changes is how you reach it. The API gives programmatic, granular access, which lets you run deeper analysis than the Console offers. It is supported for Claude Console organizations and needs Admin API credentials. For something new, look at the Usage and Cost Analytics API (beta), which Anthropic recommends for new integrations and which has more grouping and filtering dimensions.